**Max text length, dropdown size and field length for Zoom Team Chat bot cards?**

The Zoom plugin's message card reference, in the anthropics/knowledge-work-plugins repository, allows up to 4,096 characters of message text. A dropdown, which is a select menu, can offer no more than 100 options. Fields are key-value pairs displayed in columns, and the key and the value each have their own ceiling of 256 characters. In the pair below, "Priority" and "High" are measured separately against that 256:

```javascript
{ "key": "Priority", "value": "High" }
```

A select menu with 150 choices would exceed the dropdown limit, and a 5,000-character message would exceed the text limit.